The head of engineering at a media group inherited three teams after a merger. One builds on Amazon's cloud, one on Google's and one on Microsoft's. He would like all of them to use the same model without moving anyone to a new provider.

Claude Opus 5 is offered in five places:

- the Claude API
- Claude Platform on AWS
- Claude in Amazon Bedrock
- Claude on Google Cloud
- Claude in Microsoft Foundry

That list covers each of his teams. The Amazon team has two routes, Claude Platform on AWS and Claude in Amazon Bedrock, which Anthropic lists separately. The Google team can use Claude on Google Cloud, and the Microsoft team can use Claude in Microsoft Foundry. Any of them could also call Opus 5 through the Claude API.